Tomás, a wedding photographer, admires the layout of another studio's website but hesitates to imitate it. He does not want that studio's pictures, logo or wording turning up on his own pages, and he has noticed that the site has a client login and a deposit form as well.

WeInc addresses this in its listing for Copy Any Design, a plugin in the Claude marketplace that rebuilds a site's design for the user's business. The company states that only the design is copied. It says that the other site's words, photos, logos, names, sign-in or payment forms and tracking code are never taken, and that every page is checked before it is saved. By that account, the login and the deposit form stay behind along with the photographs. Tomás gets the layout with his own name and words, and he can tell Claude, "Use my own photos".